**Two ways to get JSON out of Claude**

An application that needs JSON from Claude can rely on prompting, without constrained sampling, or it can extract the structured data through tool use. The Claude Cookbook has a recipe for each. The prompting approach is in "Prompting Claude for 'JSON mode'", dated March 2024. The tool-based approach followed in April 2024 under the title "Extracting structured JSON using Claude and tool use".